Say you're taking self-hosted Claude Managed Agents from 0.20.0 back to 0.18.0 on Kubernetes and want to confirm which release wrote the migration log on screen. Seeing the new release's number means rerunning `kubectl -n cma-server logs job/$server-migrate`, where `$server` is the server Deployment's name. Finding no log after a failed migration means deploying the server chart with `helm upgrade` once more, as such a log disappears. The correct log has the old release's number right after `binary:`.